The `.claude.json` file is the second place where the Claude Code ROI guide sets up the Linear MCP server, offered as an alternative to the CLI. Inside the `mcpServers` object sits an entry named `"linear"` whose type is `stdio`, whose command is `npx`, and whose arguments are `-y`, `mcp-remote` and Linear's MCP URL:

```json
{
  "mcpServers": {
    "linear": {
      "type": "stdio", 
      "command": "npx",
      "args": ["-y", "mcp-remote", "https://mcp.linear.app/sse"]
    }
  }
}
```